`client.organization.analytics.summaries.list(**params)` lists organization analytics summaries in the Anthropic Python SDK. It sends GET /v1/organizations/analytics/summaries and returns `SyncPageCursor[AnalyticsSingleDayActivitySummary]`. User activity has its own method, `client.organization.analytics.users.list(**params)`, which sends GET /v1/organizations/analytics/users and returns `SyncPageCursor[AnalyticsUserActivity]`. In the code, `client` is the SDK client and `params` holds each request's keyword parameters.

```python
summaries = client.organization.analytics.summaries.list(**params)
activity = client.organization.analytics.users.list(**params)
```